A download entry's `url` needs cleaning but no escaping. In the Claude API's browser use tool (`browser_toolset_20260801`), this value comes from the remote server, and after redirects it often carries signed credentials in its query string. Strip the query parameters you don't want in Claude's context, and sanitize the value before reporting it in a `browser_state` block's `state_changes` or using it in a filesystem path. Escaping is the API's job: it wraps `url`, `path` and `error` in double quotes and escapes the double quotes and backslashes inside them, so the application must not pre-escape those three values.